# Worked example: creating the `agent-proxy` account on Ubuntu

An administrator is preparing an Ubuntu VM for Claude Code's self-hosted Agent Proxy, the public-beta proxy that carries self-hosted runners' outbound traffic. The proxy needs its own account and its own Claude Code install. The same commands work on Debian, and she runs them from her own login.

She starts with `sudo -l` and looks for `use_pty`, a check that comes before any `sudo -u agent-proxy` command. It is missing on this VM, so she opens `visudo` and adds `Defaults use_pty`.

Next she creates the account. It is non-root, named `agent-proxy`, and has neither `sudo` nor a group that gives root. Its primary group has the same name and contains that account alone. The second command sets the home folder to mode 700, closing it to other accounts.

```bash
sudo useradd --system --user-group --create-home --home-dir /var/lib/agent-proxy --shell /usr/sbin/nologin agent-proxy
sudo chmod 700 /var/lib/agent-proxy
```

The proxy requires Claude Code v2.1.352 or later, installed with the native installer for this account alone. She runs the installer as `agent-proxy`, and it uses the `latest` channel by default.

```bash
sudo -u agent-proxy -H bash -c 'curl -fsSL https://claude.ai/install.sh | bash'
```

With this home folder, the account's `claude` is `/var/lib/agent-proxy/.local/bin/claude`. Later setup commands use that path, and she uses this install only for the proxy.

Last, she turns off automatic updates in the account's `~/.claude/settings.json`:

```json
{
  "env": {
    "DISABLE_AUTOUPDATER": "1"
  }
}
```

She leaves `CLAUDE_CODE_DISABLE_NONESSENTIAL_TRAFFIC` unset for `agent-proxy`.